**`GOOGLE_APPLICATION_CREDENTIALS` for the self-hosted Agent Proxy**

`GOOGLE_APPLICATION_CREDENTIALS` is the environment variable that gives Claude Code's self-hosted Agent Proxy a Google Cloud identity from a credential file. Set it to the file's path. This is useful, for example, on a machine outside Google Cloud. A successful start doesn't prove that the file is valid, because the proxy starts even with a bad file. Send a test request to confirm that the identity works.